**Our HTTP wrapper targets several clouds, and I'd like one constant for the memory store beta flag. Is a single value enough?**

You need two values, chosen by platform. Memory stores are the beta Claude Managed Agents feature that keeps information across sessions, and their requests require these beta headers:

| Platform | Header on memory store requests |
| --- | --- |
| Claude API | `agent-memory-2026-07-22` |
| Claude Platform on AWS | `agent-memory-2026-07-22` |
| Claude Models on Google Cloud (Anthropic managed) | `agent-memory-2026-07-22` |
| Amazon Bedrock | `managed-agents-2026-04-01` |

Sending both as a catch-all fails: on the first three platforms, the combination returns a 400 error on a memory store call, and `agent-memory-2026-07-22` shouldn't be sent to Bedrock. Session endpoints, including attaching a store to a session, use `managed-agents-2026-04-01`.